When a new regional office asks to bring its Claude organization under the company's parent, or an old one is closed down, a property-management group wants a note posted in its IT chat channel. Today that depends on someone remembering to mention it.

The Compliance API offers two ways to track organization membership. The Activity Feed surfaces membership events through four activity types:

- `org_parent_join_proposal_created`
- `org_join_proposal_decided`
- `org_deletion_requested`
- `org_deleted_via_bulk`

The bot can watch for these and post a message for each. The second way is to relist periodically: call List organizations (`GET /v1/compliance/organizations`, with a Compliance Access Key holding `read:compliance_org_data`) on a schedule and compare the `uuid` values with the previous run. Each pass has to follow the `next_page` token through every page, or organizations on later pages will look as if they left.